`./cma-server-admin revoke-key` revokes one environment key, the credential that workers authenticate with in self-hosted Claude Managed Agents. You need it after restoring a database backup that predates a revocation, because the restore makes the revoked key work again. Run it from the old archive's top directory, with the environment's ID in `-env` and the key's ID in `-key-id`:

```bash
echo "$ANTHROPIC_API_KEY" | ./cma-server-admin revoke-key \
  -base-url http://127.0.0.1:8400 -env env_01595EKxaaTTGwwY3kyXdtbs \
  -key-id etok_01AbCdEfGhIjKlMnOpQrStUv -key-file -
```

Repeat the command for each key that you had revoked.